`plugins()` is the beta sub-resource for a Claude Tag bundle's plugins in the Anthropic Rust SDK, reached as `client.beta().organization().claude_tag().bundles().plugins()`. It has only two methods, both on `/v1/organizations/claude_tag/bundles/{bundle_id}/plugins`. `retrieve(PluginRetrieveParams)` sends `GET` and `update(PluginUpdateParams)` sends `POST`, and awaiting either returns `BetaClaudeTagBundlePlugins`. The path identifies the bundle and carries no ID for an individual plugin.

```rust
// params is a PluginRetrieveParams
// awaiting returns BetaClaudeTagBundlePlugins
client.beta().organization().claude_tag().bundles().plugins().retrieve(params).await
```